**Finding agent code written for an older model**

Sofia inherited a customer-support agent whose surrounding code is full of iteration caps, injected reminders and startup logic that were tuned for earlier models. She has been reading it file by file, guessing what is obsolete.

Claude Code 2.1.335 (December 3, 2026) added a command aimed at this harness, meaning the code that runs around an agent:

```
/claude-api harness-audit
```

It finds harness code written for older models, covering loop limits, sub-agents, context management, injected reminders and session-start code, and it proposes fixes as a diff she can review.

For the prompts themselves, she can use `/claude-api prompt-audit`. The same release improved it to flag broad ask-first rules, always-delegate instructions and "treat earlier answers as done" lines, while keeping stop-early guidance that the model needs.